Among the key capabilities of the MLflow Skills plugin for Claude Code is automatic tracing instrumentation. According to the plugin's Claude marketplace listing, the instrumentation covers two languages, Python and TypeScript, and works across popular frameworks. The listing names LangGraph, LangChain, OpenAI and CrewAI, and adds "and more" after those four. The plugin requires MLflow 3.8+.